**Q: What does the outside-counsel briefing tell counsel up front, and what kind of answer does it ask for?**

The template in the international-expansion skill of Anthropic's employment-legal plugin opens with the facts of the plan. It gives the number of employees to be hired, the country, the start date, the roles and the target headcount over 12 months. It also states the preferred structure, which is EOR (employer of record), entity or undecided, and makes that preference subject to outside counsel's advice and to tax counsel.

On format, the request reads: "Please answer as questions with cites to primary law, not as a reference table — we want to be able to track changes over time."